A manufacturer that wants drafts of quotes, quality reports, and supplier requests can have them prepared from the systems it already operates. Anthropic describes a plugin for Claude that does this work with 17 skills and four connectors, which are Autodesk Fusion, Infor, Microsoft 365, and Oracle NetSuite. That plugin is called Claude for Manufacturing.